A video-game studio has ended its contract with a customer-support platform and emails the platform's developer: "We're done, so can we tear down our storage bucket and revoke the key tonight?" The studio held its own bucket under Enterprise Frontier Safeguards (EFS) on Claude Platform, and the platform is deleting the studio's user profile.

The answer is to hold off. The platform should have the customer keep the bucket, any key, and Anthropic's access to both. This applies even though archiving the linked workspace during the deletion detaches the bucket.

Before the studio removes Anthropic's access, the platform talks to its Anthropic account team. The developer's reply should ask the studio to leave the bucket, the key, and the access permissions as they are until that conversation has taken place.